A supervising attorney at a law school clinic may want Claude's student-facing skills to work differently for an immigration clinic than for a housing clinic. Anthropic's legal-clinic plugin, found in the claude-for-legal repository on GitHub, handles this with a guide per practice area that the supervisor authors and can later revise. The skill that helps produce it is build-guide, invoked as `/legal-clinic:build-guide`, optionally followed by a practice area such as "housing" or "immigration".